**Encryption keys and Configure: restoring two Console controls**

**Encryption keys** and **Configure** can each be missing from the Claude Console for a platform offering Enterprise Frontier Safeguards (EFS). For **Encryption keys**, confirm that you have the Organization Admin role and that **Organization** is selected on the **Data retention** page. If it's still absent a day after you got EFS access, ask your account team or contact Anthropic support. For **Configure** on the **Programs** page, check your access to EFS.